A furniture configurator with a Claude-powered design chat has signed a cabinet maker that stores its Claude safety data in a bucket of its own. The bucket is connected, and the developer wonders whether production requests can be switched over first and the rest tidied up afterward.

Enterprise Frontier Safeguards (EFS) on Claude Platform puts real traffic last. The remaining steps run in this order:

1. Create a workspace linked to the cabinet maker.
2. Tell the cabinet maker what to expect, including that Anthropic doesn't notify them of a Safety Case and that new objects can be slow to appear.
3. Send test requests through the linked workspace with their user profile ID, while they check their Amazon S3 or Google Cloud Storage bucket for new objects.
4. Send real requests through the linked workspace, with the user profile ID on every request.

The setup requires the Organization Admin role and a customer user profile that Anthropic has approved.